Sixteen departments, the whole of the company, received Claude Enterprise in a rollout described in one of Anthropic's customer Q&As. The engineers there went a step further afterward: they adopted Claude Cowork and began turning spreadsheets and checklists into guided, reusable workflows. The company is Jamf, a large software business in North America, whose work is managing and securing Apple devices for a worldwide base of more than 70,000 customers.